**First steps when `ClaudeRunnersBelowFloor` fires**

*First week on call, and I just got a critical page called ClaudeRunnersBelowFloor. Where do I look?*

Start with the runner workloads. The alert comes from a Claude Code self-hosted environment (public beta on Team and Enterprise plans), where runners are the processes that execute cloud sessions on your hosts. It means a fixed fleet has had fewer registered and scraped runners than its configured floor for 10 minutes. If every runner turns out to be running, move on to the Prometheus scrape targets, since the alert counts only runners that are being scraped. The alert's summary gives the current count and the same order:

```yaml
summary: "Runners registered and scraped: {{ $value }}, below the floor. Check the runner workloads first, then the scrape targets if all are running."
```